Marcus has been burned before by automation that left an old application listening on his laptop and reported "finished" while helpers were still working. He wants to know what cleanup to expect when Claude rewrites a module for him. The `modernize-transform` command of the Code Modernization plugin addresses both worries in its instructions.

First, Claude is told to run every subagent (a helper agent it spawns, such as the test-engineer) in the foreground and wait for its result. The wording is direct: "never end your turn while one is still running."

Second, any server or other process that Claude started has to be stopped before it finishes. The examples given are a legacy app on a local port and a watcher. Claude is also told to say that it stopped them, so Marcus should see that confirmation in the reply.